AI Fluency for Scientists (beta) is a Claude Academy course for working scientists in the life sciences, whether bench, computational or clinical. No AI experience is needed. The course has 40 lessons, takes 3 hours and offers no completion badge. Each lesson takes 2 to 7 minutes, and most lessons are hands-on exercises done in Claude.